`max_tokens`, spelled `maxTokens` in the Java and PHP SDKs and `MaxTokens` in the C# and Go SDKs, limits more than the reply when threshold compaction (beta) is active on the Claude Messages API. The summary of older context falls under the same cap. A value that is too small can leave the summary cut off or missing, and the API reports no error when that happens.